One Docker image holds everything for a catering firm's menu-costing agent: the desktop, the costing program, an email client, a mounted shared drive and the script that talks to Claude. It was convenient to build, and it needs splitting before real use.

With the computer toolset, in beta in the Claude Python and TypeScript SDKs, anything other than a throwaway machine calls for an isolated desktop. Each session gets its own dedicated container or VM with minimal privileges. That environment carries no credentials and no host mounts, so the shared drive goes. Only the applications the task needs are installed, so the email client goes too.

The script that calls the Claude API moves outside the container or VM. The SDK doesn't set up any of this isolation; it is the job of the driver and the deployment.